**Our platform team asked whether the MCP tunnel Helm deployment is hardened out of the box or whether we own that part. Which is it?**

You own it. The steps for deploying the Claude Enterprise MCP tunnel chart produce a reference deployment, and adapting it to your organization's security requirements is your responsibility. Several points need your attention in practice. The proxy doesn't authenticate callers, so any process that reaches it can reach your MCP servers. The chart's NetworkPolicy blocks ingress only if your cluster's network plugin enforces it, which you should confirm. You can also narrow `upstream.allowed_ips` to the smallest IPv4 ranges covering your servers, and review the rendered manifests to check that each image has a digest you verified.